A single invalid entry used to make Claude Code silently discard an entire remote-managed settings payload. Now the valid policies in that payload still take effect, and the validation error is shown. Separately, the size at which Claude Code warns "CLAUDE.md is too long" was tied to the context window of the model in use. Both changes came in Claude Code 2.1.169.